Because each helper agent in Anthropic's email-agent demo is optimized for particular tasks, picking the correct one matters; once picked, it should get clear instructions on what to look for; and the results should use markdown along with email ID references so they are clear. These three points are the best practices set out in the "Email Agent Subagent Selection Guide", the demo's `CLAUDE.MD` file in the GitHub repository anthropics/claude-agent-sdk-demos.